**Returning text and data together from a Ruby MCP tool**

A weather alerts tool has two audiences: the model, which reads text, and applications, which use JSON directly. A Model Context Protocol (MCP) tool in Ruby serves both with one return value. An array containing `{ type: "text", text: text }` supplies the readable version, while `structured_content: { alerts: alerts }` supplies data conforming to the tool's output schema, which a tool that declares such a schema must return unless the result is an error. In the Ruby MCP SDK, both are passed to `MCP::Tool::Response.new`:

```ruby
MCP::Tool::Response.new([{ type: "text", text: text }], structured_content: { alerts: alerts })
```